**Why `/etc/claude-code` can be skipped on WSL with inheritance off**

Managed settings in `/etc/claude-code` may go unread by Claude Code on WSL even when Windows inheritance was never enabled. Starting with v2.1.282, two Windows-side problems trigger this: an HKLM value that is too large for Claude Code to read, or an existing but unreadable managed settings file in `C:\Program Files\ClaudeCode\`. Changing the Windows policy chain switch makes no difference to this skip, which occurs whether `wslInheritsWindowsSettings` is on or off.